**When a Slack thread with Claude no longer fits its topic**

Sometimes a bug report proves to be the owning team's business and should live in their channel. At other times a request needs to be handed to another team, or a side question grows large enough to need separate space. In each case the discussion has become too big for the thread where it began. Claude Tag, which is Claude in Slack, handles this with `!fork`, sent from a public-channel thread that includes Claude.

```text
@Claude !fork #channel take over this bug report
```